Social Media & Scheduling - Automations.app is a plugin listed in the Claude marketplace, in the plugins area at claude.com/marketplace/plugins. Its listing describes it as a tool for planning two things: social media content and social media scheduling. The listing says the plugin does this work with 10 skills.